**Business rule card, P0: what do these mean in Code Modernization?**

Both are terms from the Code Modernization plugin for Claude Code. A business rule card describes one thing the legacy system does. It is written in Given / When / Then form and carries the file and line it comes from, so a person can open the code and check it.

P0 is the top priority. A rule is P0 when getting it wrong would defeat the system's purpose, or would be costly or irreversible. Every rule that does not meet that bar is classed as P1 or P2.